Before her bank begins another attempt to update its core software, a program manager named Adaeze has to brief the steering committee. The members will ask why such efforts go wrong, whether AI makes a difference, and what other large organizations have learned.

Those three questions match topics in Anthropic's on-demand webinar "Modernizing Legacy Code with Claude Code." It covers why modernization programs fail. It covers what changes when agents do the work. It also shares lessons from real-world enterprise modernization programs, including programs in regulated industries. Anthropic's Applied AI and Claude Code teams present the session, and one of the featured speakers is Belinda Neal, Anthropic's Managing Director for Financial Services. Since the webinar is available on demand, Adaeze can watch it ahead of the meeting and draw on all three topics for her briefing.